**No Homebrew on my machine. Can I still install the `ant` CLI for the Claude API?**

Yes. Homebrew is one option on macOS, and the install script covers more platforms. On macOS, Linux, or Windows Subsystem for Linux (WSL), fetch and run the script with curl:

```bash
curl -fsSL https://platform.claude.com/install/ant.sh | sh
```

Mac users who do have Homebrew can install `ant` from Anthropic's tap instead:

```bash
brew install anthropics/tap/ant
```

Either command installs `ant`, the command-line tool that reaches the Claude API from your terminal. Choose the curl script for Linux or WSL, and choose whichever you like on macOS.